**`bearerTokenType` in `inferenceGatewayOidc` (Claude Desktop on 3P)**

`bearerTokenType` selects which token Claude Desktop on third-party (3P) sends to the gateway as the bearer. `id_token`, the default, has `clientId` as its audience (`aud`). `access_token` suits a gateway, proxy or server that validates as an OAuth resource server, and that server must be the token's audience. In access-token mode, add the server's API scope to `scopes`. With Entra ID the scopes decide the audience, for example `api://<server-app-id>/.default`. The parent object `inferenceGatewayOidc` is deprecated but keeps working.